**SEP pull requests that predate MCP's release cycle**

A Specification Enhancement Proposal (SEP) pull request for the Model Context Protocol (MCP) remains valid if it was opened before the six-month release cycle took effect. It keeps its number, its discussion and any completed decisions, and the author does not have to close and recreate it. Two things are required before its next formal review: sponsorship from a working group or from the Core Maintainer group, and an entry in the SEP review queue.